**Q: We configured Claude Desktop through Setup. I'd like a small device profile with our logo and maybe the Auto mode classifier model. Will that wipe what we did in Setup?**

It depends on which key goes in. In Claude Desktop v5.11492.0 (2026-11-12), a device profile containing `autoModeClassifierModel` (the Auto mode classifier model) or `enforceConsoleSignInOrgList` (enforcing Required organization for Claude Console sign-in) replaced the settings made in Setup, even on devices running that version.

A profile with only the other three keys from that release left Setup's settings in place. Those were `remoteFileDownloads` (beta), `builtinBrowserClientCertificateHosts` and `deploymentLogo`. So a logo-only profile kept your Setup configuration, and adding the classifier model replaced it. Either way, devices had to be updated before the logo or classifier key went in, because older Linux and Windows versions could refuse the profile.